An executive assistant, Daniel Okoye, spends his day among messages, meeting invitations and documents. He wants to know how many different products the productivity plugin in anthropics/knowledge-work-plugins comes prepared for across those three kinds of work.

The answer is one. Microsoft 365 is the included server for three of the plugin's connector categories: email, calendar and office suite. In plugin files these appear as the placeholders `~~email`, `~~calendar` and `~~office suite`, each standing for the tool that the user connects in that category. If Daniel's company runs on Microsoft 365, the included server matches his inbox, his schedule and his documents alike. The plugin's CONNECTORS.md lists no other options for these three categories, unlike chat, knowledge base and project tracker, where it names alternatives.